# The life of a token in the local Microsoft 365 connector

The local Microsoft 365 connector is a server that Claude Desktop on 3P runs as a process on each user's device. The user signs in to Microsoft Entra there, and the server calls Microsoft Graph directly with the resulting tokens.

**Storage.** Those Entra tokens stay on the device. Claude Desktop encrypts them with the operating system's secure storage and keeps a separate token store for each configured connector entry. Because the tokens survive an app restart, a user isn't prompted to sign in at every session.

**Lifetime.** The entry's `continuousAccessEvaluation` field, which Claude Desktop honors from version 1.49585.0, decides what kind of Graph token is requested. At its default of `enabled`, the connector asks for Continuous Access Evaluation-capable tokens, which live up to about 28 hours but stop working within minutes once an administrator revokes the user's sessions or disables the account in Entra. If the tenant enforces an IP named-location or Global Secure Access compliant-network Conditional Access policy, the tokens also fail when used from outside that network. With `disabled`, the connector holds standard one-hour tokens, and a revocation has no effect until the current access token runs out.

**End.** Choosing **Disconnect** in the menu on the connector's row signs the user out and deletes the stored tokens. One thing outlasts it. When the sign-in went through the OS identity broker (the system account picker on Windows and macOS), the work or school account belongs to the operating system and stays on the device. Ending the sign-in then takes one more action: remove the account in Windows Settings (**Accounts → Access work or school**) or in macOS Company Portal, or revoke the user's sessions in Entra.